An office manager asks a consultancy's assistant whether a client has paid an invoice, and the assistant pulls up the project record, which holds no payment details. The developer who built it on the Claude Messages API already has a separate tool for billing.

The fix goes in the project tool's `description`, the plain text in a tool definition that Claude reads. Saying when to use a tool and when not to helps Claude avoid calling the wrong one, and the description can name the tools to use instead. Meridian, a fictional engineering consultancy in a Claude Academy lesson, limits its `lookup_project_status` tool to questions about one specific project and ends the description this way:

```text
This tool does not return permit or invoicing information.
Use get_permit_status or get_billing_summary for those.
```

The developer adds the same kind of sentences, using the exact names of his own tools.